An MCP server cannot force the client to sample a particular model. Whatever it says about model names, cost, speed or intelligence counts as advice: the client decides what the request means, weighs it against its other considerations, and MAY disregard it completely. This advisory status applies to `ModelPreferences` in the Model Context Protocol's sampling feature, a type marked deprecated as of protocol version 2026-07-28.